### Workspace update, cost report and Admin API errors from 2026-11-30 in PHP

Workspace updates, cost reports and the Admin API each received new error codes in the Anthropic PHP SDK release of 2026-11-30. For updating a workspace, the new code was `user_profile_cleared`. Cost reports got codes covering size limits. On the Admin API, the added code was `api_key_requester_unconfirmed`. PHP applications that handle these cases through the SDK need anthropic-sdk-php version 1.15.0, the release that introduced them, or a later one.